While inspecting raw entries in her newsroom's Access Transparency transparency log (beta), a developer notices that the first byte differs between older and newer records. She starts adding a database column to remember which format each event used.

The column is not needed. That byte is the leaf version: a leaf is an event's entry in the log, and the version says which set of fields the leaf commits to. One log can hold leaves of more than one version. A verifier rebuilds the applicable entries for an event and accepts the event if its inclusion proof, the evidence that it is in the log, matches one of them.

What she does need is a release of `axt-verify`, Anthropic's open-source verifier, that rebuilds the newest version her log writes. With Go 1.27 or newer:

```bash
go install github.com/anthropics/axt-verify/cmd/axt-verify@latest
```